Bullets that swell to 5-7 sentences are the main reason a Corporate Development tear sheet runs onto a third page, according to the `corp-dev.md` reference in S&P Global's tear-sheet skill (anthropics/financial-services), which says this happens frequently. Its remedy is a firm cap: two or three sentences for each bucket, the insight first, a single specific data point in support, and any excess shifted to Integration Considerations. The cap applies to the three buckets of Strategic Fit Analysis.